A plugin author adds a new subagent, reloads plugins in her running session, and asks the SDK for the subagent list again. The new one is missing from the picker in her app, and she starts looking for a mistake in her plugin.

The cause is the method she called. In the TypeScript Agent SDK, `supportedAgents()` keeps returning the list captured at initialization, so a plugin reload doesn't change what it returns. The set of subagents after a reload is in the `agents` field of the response from `reloadPlugins()`, in the same shape that `supportedAgents()` uses.

```typescript
// q is the Query object that query() returned
const result = await q.reloadPlugins();
console.log(result.agents); // the session's subagents after the reload
```

She fills the picker from `result.agents` after each reload.